The bookkeeper for a candle maker is assembling a spreadsheet so that Claude can say what to restock. She wonders which columns to include, and whether the shelf count from two weeks ago will do.

The inventory-planner skill in Anthropic's Small Business plugin needs these details for each item: SKU (the item's stock code), name, units sold by date, current stock on hand, unit cost, unit price, vendor, and lead time if known. Lead time is how long an order takes to arrive. If it is missing, Claude asks for it once and remembers it.

On the old count, the skill tells Claude to say what date the count is as of. The reason it gives is that a stock figure two weeks old produces a stockout date, the day an item runs out, that is two weeks wrong.